The 4Ds is a framework that learners take away from Claude Academy's AI Fluency for Students course. Its purpose is thoughtful AI interactions, and the course names four qualities those interactions should have: effective, efficient, ethical and safe. The closing summary of Lesson 5, "Being the human in the loop," lists the 4Ds first among the things learners have on completing the course.